Ahmed is writing a parser at a podcast hosting company. His first draft treats every value in an identity provider record from the Claude API as flat text, and he wants to check that assumption against a sample before shipping.

The record comes from the Get Federation Issuer endpoint, `GET /v1/organizations/federation_issuers/{federation_issuer_id}`, which returns a federation issuer (a registered external OIDC identity provider). In the example response, `jwks` is a nested object rather than a string:

```json
"jwks": {
  "type": "discovery",
  "ca_cert_pem": "ca_cert_pem",
  "discovery_base": "discovery_base"
}
```

Its `type` is `"discovery"`, and it sits alongside the fields `ca_cert_pem` and `discovery_base`, whose example values simply repeat the field names. Ahmed changes his parser to read `jwks` as an object. To fetch a real record, he needs an OAuth access token with the `org:admin` scope; Admin API keys are not accepted.